**Nothing starts after requiring the sign-in**

An IT generalist at a small analytics firm makes the company sign-in mandatory on developer computers by adding a single key. Within minutes, developers report that sessions on their cloud provider refuse to start.

The key is `enforceAnthropicSignIn`, set in the computer's managed settings for Claude Code in the terminal under the Enterprise Admin Console. If it's set with neither `forceLoginOrgUUID` nor `allowedAdminConsoleOrgUUIDs`, no session starts on a cloud provider or a custom base URL. He needs to add one of those two keys, which name the organization, to the managed settings.

Two more limits matter. `enforceAnthropicSignIn` applies only when Claude Code can read the managed settings that set it, so it has no effect on a computer where they can't be read. It also shouldn't be set on a computer that runs Claude Desktop on the firm's provider.